**Launch checklist for a feature built on programmatic tool calling**

Before shipping, walk through these items. Programmatic tool calling means that Claude writes code, the code runs in a code execution container, and that code calls the tools you defined.

**API surface**

- [ ] The feature is built on the Messages API. That is how programmatic tool calling is offered on every platform that supports it.
- [ ] No part of the plan expects it in Managed Agents, where programmatic tool calling is not available.

**Model and tool**

- [ ] The chosen model is on the supported list for the chosen platform. Availability covers select Claude models only, and the lists differ: Claude Mythos 5.2, for example, is listed on the Claude API but not on Claude Platform on AWS.
- [ ] The request includes the code execution tool at version `code_execution_20260120` or later.

**Data handling**

These two items apply to `/v1/messages` requests that use the `code_execution` tool.

- [ ] The team has recorded that the feature is not eligible for zero data retention (ZDR). The reason is structural: it runs on code execution containers, and container data, which includes execution artifacts and outputs, is kept for up to 30 days.
- [ ] The team has recorded that the feature is not HIPAA eligible.

| Question | Answer for programmatic tool calling |
| --- | --- |
| Messages API | Available on select models |
| Managed Agents | Not available |
| Zero data retention | Not eligible |
| HIPAA | Not eligible |
| Container data retention | Up to 30 days |